Model Context Protocol (MCP) extends what Claude can access and use, according to Anthropic's article "Extending Claude's capabilities with skills and MCP servers" (December 19, 2025). An MCP server gives Claude access to an external system, service or platform. The article recommends one for real-time data access, such as searching Notion pages, reading Slack messages and querying databases. It also recommends one for actions in external systems, such as creating GitHub issues, updating project management tools and sending notifications.